The initiating-coverage skill, in the equity-research plugin of Anthropic's anthropics/financial-services repository, puts a hard gate in front of Task 3 (Valuation Analysis): "DO NOT START THIS TASK UNLESS TASK 2 IS COMPLETE". Task 2 is Financial Modeling, and the valuation requires the financial model it produces. If Task 2 is not complete, Claude is told to stop immediately, inform the user that Task 2 must be completed first, and neither attempt to proceed nor create placeholder valuations.